**Q: Is `Sales_DB` an OK route name for a Claude Enterprise MCP tunnel on Docker Compose? And what format does the address take?**

`Sales_DB` breaks the rule. A route, which maps a name to an internal server in `config/mcp-proxy.yaml`, can only have lowercase letters, digits, and hyphens in its name, so `sales-db` works.

The internal URL takes the form `scheme://host:port` and has no path. Here is a valid entry:

```yaml
routes:
  docs: http://docs-mcp.example.corp:8080
```

An `https://` address has one more requirement. It needs either `include_system_cas` or a mounted `ca_file`, both of which are proxy settings.